**Which skills does the Claude marketplace listing show for the Legal plugin?**

Six appear under "What's included":

- brief, which generates contextual briefings for legal work
- compliance-check, which checks a proposed action, product feature or business initiative
- legal-response, which generates replies to common legal inquiries from configured templates
- legal-risk-assessment, which assesses and classifies legal risks
- meeting-briefing, which prepares briefings for meetings with legal relevance and tracks the resulting action items
- review-contract, which reviews a contract against the organization's negotiation playbook

The Legal plugin is meant for in-house legal teams, and its listing says that licensed attorneys should review all outputs.